**Autoscaling question: is there some signal I can poll to decide when our self-hosted Claude Managed Agents setup needs more workers?**

Poll WorkQueueStats. In Claude Managed Agents (beta), a self-hosted environment has a work queue, and this operation reports three things about it: depth, pending and workers. The route sits under the environment's ID, so each environment is queried separately:

```
GET /v1/environments/{environment_id}/work/stats
x-api-key: <your API key>
anthropic-version: 2026-10-21
anthropic-beta: managed-agents-2026-04-01
```

Authentication for this call uses the `x-api-key` header. If your scaling logic is written in Python or TypeScript, the SDK method is `client.beta.environments.work.stats`, and the SDK adds the `managed-agents-2026-04-01` beta header for you. The operation is meant for self-hosted environments, meaning those configured with `type: "self_hosted"`.